Two teammates at a startup have never approved a single website for Claude Code's shell commands. When a script reaches for a new server, Elena gets a prompt and Joon's command is blocked, and they cannot see why.

They run different permission modes. While Bash sandboxing is on, the permission mode still decides two things: what happens when a command tries to connect to a host that hasn't been allowed, and what happens when Claude asks to run a command unsandboxed, such as after a failure. This holds in both sandbox modes and even with an empty list of allowed domains. Elena's Manual mode asks, while Joon's `dontAsk` mode blocks.

Some refusals come earlier. A denied domain, the `strictAllowlist` setting, or the managed `allowManagedDomainsOnly` setting can refuse a host before the permission mode sees it.